Claude for Microsoft 365 is best suited to in-place drafting, redlining and comparison across the Microsoft 365 suite, according to Anthropic's guide for the legal industry. Context carries from one app to another, which means a redline drafted in Word can be turned into a client update without rebuilding anything. The guide lists all legal staff as its primary users.